Session threads in Claude Managed Agents, one for each agent working in a multiagent session, are available on four platforms. They are the Claude API, Amazon Bedrock, Claude Platform on AWS, and Claude Models on Google Cloud (Anthropic managed). The status on each of the four is beta, it covers all models of the Managed Agents API, and the required beta header is `managed-agents-2026-04-01`.